The 0.025x cache read multiplier on Claude Fable 5.2, Claude Fable 5.1, Claude Mythos 5.2 and Claude Mythos 5.1 is what makes prompt cache keep-alives (requests sent only to refresh an idle entry) economical. At that fraction of base input price a read is nearly free, and a miss is far more expensive relative to a hit. Other models price reads differently: 0.05x on Claude Opus 5.6, Claude Opus 5.5, Claude Sonnet 5.6 and Claude Sonnet 5.5, and 0.1x elsewhere.